The Claude Fable 5.2 launch offers, which provide extra Fable usage from November 9, 2026, are open to Pro, Max, and Ultra plans, to standard and premium seats on Team plans, and to premium seats on legacy seat-based Enterprise plans. Four groups are excluded: the Free plan, standard seats on legacy seat-based Enterprise plans, self-serve Enterprise plans, and usage-based Enterprise plans. One further exception concerns Fable limit resets, the part of the offers that restores usage spent on Fable models: these resets aren't available on HIPAA-ready Enterprise plans.